# True or false: five beliefs about Claude Haiku 5.5

Each statement concerns Messages API code moving from Claude Haiku 4.5 to Claude Haiku 5.5.

**"A different tokenizer means rewriting my response parser."** False as far as the tokenizer goes. Claude Haiku 5.5 uses the tokenizer of Claude 4.7 and later models, and requests, responses and streaming events keep their shape. The numbers are what move: approximately 30 percent more tokens for the same input text, with the exact figure varying by content.

**"An empty `thinking` field signals a failure."** False. Empty thinking text is the default on Claude Haiku 5.5, where each thinking block (the content block for the model's reasoning) has only a `signature`. Sending `thinking: {"type": "adaptive", "display": "summarized"}` produces the summarized thinking familiar from Claude Haiku 4.5.

**"A response can hit its limit without producing a word of text."** True. Claude Haiku 5.5 counts thinking toward `max_tokens`, so a tight limit can end the response with `stop_reason: "max_tokens"` ahead of any text. Either give `max_tokens` more room or pick a lower effort level, the setting in `output_config.effort` that governs how much the model thinks.

**"I should keep `top_p` and drop only `temperature`."** False. All three sampling parameters, `temperature`, `top_p` and `top_k`, are omitted from Claude Haiku 5.5 requests, and prompting takes over the job of guiding behavior.

**"The newer model gains a tool for working inside webpages."** True. Claude Haiku 5.5 supports the browser use tool, `browser_toolset_20260801`, which is unavailable on Claude Haiku 4.5.